A newly appointed tenant administrator for Claude for Government has been asked to give the finance team a credential that reads spending across all the tenant's organizations. He wonders whether anything must be switched on before he makes one.

The credential is a tenant usage key, a beta feature that reads usage and estimated cost across organizations through the Analytics API. Its setting has to be turned on for the tenant first:

1. In the tenant admin portal, open **Settings > Config**.
2. Under **Admin Console**, expand **Tenant usage keys**.
3. Turn on its switch.
4. Click **Save changes**.

With that saved, he can move on to **Settings > Admin API keys** and create the key. If **Tenant usage keys** doesn't appear on the Config page at all, he should contact his Anthropic representative.